Upgrading from research preview, or contacting the Anthropic account team, is the path for certain Claude Enterprise MCP tunnels on a release before 3.0.0, because the troubleshooting steps cover them only from 3.0.0 on. To learn whether yours is affected, have an Owner or Primary Owner open its page from **Organization settings > Tunnels** in claude.ai. A **Beta** badge, a **Beta token**, or an absent **Connect tokens** section marks it as a research preview tunnel.